**Lab exercise: predict what this Python program does**

Read the following code for Claude Managed Agents (beta, header `managed-agents-2026-04-01`). Assume that `client` is an `Anthropic()` client from the Python SDK, that `agent` and `environment` were created separately beforehand, and that `RUBRIC` is a markdown string of scoring criteria.

```python
session = client.beta.sessions.create(
    agent=agent.id,
    environment_id=environment.id,
    title="Financial analysis on Costco",
)

client.beta.sessions.events.send(
    session_id=session.id,
    events=[
        {
            "type": "user.define_outcome",
            "description": "Build a DCF model for Costco in .xlsx",
            "rubric": {"type": "text", "content": RUBRIC},
            "max_iterations": 5,
        }
    ],
)
```

**Task 1. Identify the line that starts the work.** The `events.send` call does. The agent begins as soon as it receives `user.define_outcome`, so the absence of a user message event is not a bug.

**Task 2. State what the event tells the session.** It defines an outcome: what the end result should look like, and how to measure its quality. The agent then works toward that target, self-evaluating and iterating until the outcome is met.

**Task 3. Describe what the agent learns between iterations.** A grader checks the artifact against the rubric and returns an explanation. The explanation either summarizes which criteria passed or failed, or confirms that the rubric is satisfied. That feedback goes back to the agent for the next iteration.

**Task 4. Change the program to share one rubric among sessions.** Upload the rubric through the Files API, keep the returned object as `rubric`, and replace the inline form with `"rubric": {"type": "file", "file_id": rubric.id}`.